To have Claude repeat a task that a person has done on screen, the person can demonstrate the task once while capturing a screen recording. Claude takes the recorded walkthrough and turns it into a skill that follows the same steps and can be run again later. In Claude Cowork, the feature that does this is called Record a skill.